**Q: Estimating spend for an agent that reads roughly ten web pages per task on self-hosted Claude Managed Agents. What should go in the estimate, and which knob do I have?**

Count one additional model request for each fetch. On a self-hosted server, every `web_fetch` adds a model request, and your inference provider bills you for it. Ten fetches in a task therefore add ten billed requests.

The setting to look at is `web_tools.max_content_tokens`, which limits how many tokens of each fetched page the model reads. It is a server-wide limit that applies to every agent once you add it and apply the change. It caps the content read per page, while each fetch still adds its request. Adding this setting also turns on web tools if they were off.